Beatriz, a freelance developer maintaining a client's reporting job, expected a long history of daily Claude usage but received only seven days. Her workaround has been to shift the start date by hand and rerun the job.

The legacy Get Messages Usage Report endpoint is paginated, and daily buckets default to 7 per page. When a response has `"has_more": true`, its `next_page` field holds an opaque cursor such as `page_MjAyNS0wNS0xNFQwMDowMDowMFo=`. She passes that value as the `page` query parameter on the next request:

```bash
curl -G https://api.anthropic.com/v1/organizations/usage_report/messages \
    -H 'anthropic-version: 2026-10-21' \
    -H "Authorization: Bearer $ANTHROPIC_API_KEY" \
    -d 'starting_at=2024-10-30T23:58:27.427722Z' \
    -d 'page=page_MjAyNS0wNS0xNFQwMDowMDowMFo='
```

Her loop repeats until `has_more` is false, at which point `next_page` is `null`. New integrations should use `GET /v1/organizations/analytics/usage` in the Usage and Cost Analytics API instead.